**How can I tell which `user.custom_tool_result` events came from my client? Matching on call ID seems obvious.**

The call ID won't settle it. In Claude Managed Agents sessions with async tools, that event has two possible authors besides you. The server writes one, as an error result, when it closes a custom tool call. A script (started by the agent to make tool calls) can send one too, if its calls can use a credential that the API accepts for that.

Timing gives you one firm rule: a result that shows up before you send yours isn't yours. For a result that appears later, the ID doesn't reveal who wrote it. Never read such an event as proof that a call was approved. Track approvals in your own code, for example as a set of the call IDs that your client allowed.